# Troubleshooting: HTTP 403 from Delete Invite

**Symptom.** You call the Claude API's beta Delete Invite endpoint to remove a pending organization invite, and the response has status 403 instead of 200.

**Find the error code.** Parse the response body and look at `error.details.error_code`. That nested field is where the endpoint's specific error codes appear. In Python, with the body already parsed into a dictionary:

```python
code = body.get("error", {}).get("details", {}).get("error_code")
if code == "sandbox_egress_restricted":
    print("Delete Invite returned sandbox_egress_restricted (403)")
```

Delete Invite lists one code of its own, `sandbox_egress_restricted`, which comes with HTTP status 403. It is not the only possible failure, because any method in the API can also return the general HTTP errors. Read the code in the body rather than deciding from the status alone.

**Compare your request with a known-good shape.** While investigating, check the method, URL and headers against this command:

```bash
curl https://api.anthropic.com/v1/organizations/invites/$INVITE_ID \
    -X DELETE \
    -H 'anthropic-version: 2026-10-21' \
    -H "Authorization: Bearer $ANTHROPIC_API_KEY"
```

`INVITE_ID` fills the `invite_id` path parameter, a string that must be the ID of the Invite you want deleted. The API key is passed as a bearer token in the `Authorization` header.